A garden center's PHP website gets questions like "my roses have black spots," and the owner wants each one sorted into plant and problem. The freelancer maintaining the site has never called Claude and can't remember how the arguments are spelled.

With the Claude PHP SDK, a request begins with `$client = new Client();` and goes through `$client->messages->create()` using named arguments: `maxTokens:`, `messages:`, `model:` and, for structured outputs, `outputConfig:`. Each message is an array with `'role'` and `'content'` keys. Structured outputs suits the sorting job because it makes the response follow a JSON schema sent with the request.

```php
use Anthropic\Messages\OutputConfig;
use Anthropic\Messages\JSONOutputFormat;

$client = new Client();

$message = $client->messages->create(
    maxTokens: 1024,
    messages: [
        ['role' => 'user', 'content' => 'Sort this: my roses have black spots.'],
    ],
    model: 'claude-opus-5-6',
    outputConfig: OutputConfig::with(format: JSONOutputFormat::with(schema: [
        'type' => 'object',
        'properties' => [
            'plant' => ['type' => 'string'],
            'problem' => ['type' => 'string'],
        ],
        'required' => ['plant', 'problem'],
        'additionalProperties' => false,
    ])),
);
```